`kubectl -n cma-server scale deployment/$server --replicas=0` stops the servers of an old self-hosted Claude Managed Agents release on Kubernetes, with `$server` set to the name of the server's Deployment. A second command waits for the server pods to be deleted:

```bash
kubectl -n cma-server scale deployment/$server --replicas=0
kubectl -n cma-server wait --for=delete pod -l anthropic.com/role=server --timeout=90s
```

Run the pair last, after you have stopped the dispatcher (the sandbox manager) and ended the sandbox pods.